The shopping agent in Anthropic's commerce blueprint, which helps customers inside a company's app or website, comes with guardrails. They are designed to constrain the prices and products that the agent presents to actual catalog data. Anthropic also says that the agent avoids manipulative upsell patterns when it deals with customers.